**No workspace-wide reply mode in Claude Tag**

Making Claude answer only @-mentions across a whole Slack workspace can't be done with one workspace update in the beta Claude Tag API for Claude Enterprise organizations. This body, sent to Update Slack Workspace, gets a `400`:

```json
{"settings": {"reply_mode": {"type": "mention_only"}}}
```

A channel that is unable to hold a reply mode refuses a non-`null` value in the same way. The reason is that channels are the only level that keeps `reply_mode`, so reading a workspace shows `null` for it every time, and the mode has to be set channel by channel.